**The general Claude SSO guide is fine, but I'm stuck on something that seems particular to the identity provider we use. Is there any help organized by provider?**

Yes. In the Claude Help Center, the collection "Identity management (SSO, JIT, SCIM)" includes two sub-collections of provider-specific guidance. "Setup by identity provider" has 5 articles, and "Troubleshooting by identity provider" has another 5. If you are still doing the initial configuration, check the setup sub-collection for your provider. Since you have already hit a problem, the troubleshooting sub-collection is the better place to begin. These ten articles sit alongside the general ones, such as "Set up single sign-on (SSO)" and "Set up JIT or SCIM provisioning".